**Keeping the context table short for Claude**

Ten rows, the largest ones, are what each list retains in the table that Claude reads. A second measure trims it further: on-demand MCP tools are collapsed into a single row for their server up to the point when they get called. Claude Code 2.1.319 applied both rules to the `/context` command at the terminal.